Cache diagnostics on the Claude Messages API is best-effort: comparing a request with the previous one to explain prompt cache misses never blocks or fails the request. If diagnostic information cannot be provided, the response returns a `cache_miss_reason` of type `unavailable`. If the comparison was still running when the response was produced, the `diagnostics` field looks like this instead:

```json
{"cache_miss_reason": null}
```